**Sentry triage quickstart (`managed-agents/sentry`)**

The Sentry triage quickstart is a project in the `managed-agents/sentry` directory of the anthropics/claude-quickstarts repository. It is a scheduled Claude Managed Agent, meaning an agent that Anthropic runs for you in server-side sessions. The agent connects to Sentry's hosted MCP server and uses its tools to rank the issues of the last 24 hours. When Seer is available, the agent also asks it for root-cause analysis and remediation guidance. The result of each run is a one-page file, `TRIAGE_REPORT.md`, written to `/mnt/session/outputs/`.